Nobody has touched a public library's book-recommendation kiosk since it launched on Claude Opus 4.8. The volunteer maintaining it wants Claude Fable 5.2 and asks whether an intermediate model upgrade plan has to be invented from scratch.

It doesn't. Code on Claude Opus 4.8 or earlier follows the Claude Opus 5 migration steps, with `claude-opus-4-8` as the ID being replaced:

```python
model = "claude-opus-4-8"  # Before
model = "claude-fable-5-2"  # After
```

A further set of changes is specific to Claude Opus 4.8. The volunteer should read those first, and they win wherever the two sets differ. For example, a request with no `thinking` field runs without thinking on Claude Opus 4.8 and with adaptive thinking on Claude Fable 5.2. The prompt caching minimum falls from 1,024 to 512 tokens, and Priority Tier isn't supported. Models earlier than Claude Opus 4.8 have extra steps.